Bea's release-planning app crashed while drawing a detail pane. The agent had looked up a work item by an identifier that didn't exist, and her code read a property from nothing.

That lookup is the `TaskGet` tool of the TypeScript Agent SDK. It returns the full task record in `task`, with `id`, `subject`, `description`, `status`, `blocks` and `blockedBy`. When the ID is not found, `task` is `null`, so a guard belongs before any property access:

```typescript
function render(out: TaskGetOutput): string {
  if (out.task === null) return "Task not found";
  const { subject, status, blockedBy } = out.task;
  return `${subject} (${status}), blocked by ${blockedBy.length}`;
}
```

As of Claude Code v2.1.268, which the SDK bundles from v0.3.268, `TaskGet` comes by default only with Claude Opus 4.7, Claude Sonnet 4.6, Claude Haiku 4.5 and earlier models. Elsewhere you have to opt in.